**Q: Checklist for Performance Discernment on Claude's responses?**

Performance Discernment, in the AI Fluency framework, is the evaluation of how an AI behaved during the interaction itself. Claude Academy's AI Fluency Framework Foundations course suggests these questions when you review Claude's explanations of a topic:

- Was Claude attentive to your specific question and responsive to feedback and direction?
- Is terminology used appropriately for the topic?
- How do the tone and style affect the clarity of the explanation?

Questions about factual errors are not on this list because they belong to Product Discernment, which covers output quality. Questions about logical reasoning belong to Process Discernment, which covers how Claude approached the task.